Devon, a mobile developer, asks Claude Code to send a helper agent through a large codebase, then sits watching while that one job occupies the foreground for many minutes. He wants long jobs to step aside on their own.

Setting `CLAUDE_AUTO_BACKGROUND_TASKS` to `1` force-enables automatic backgrounding of long-running agent tasks:

```bash
export CLAUDE_AUTO_BACKGROUND_TASKS=1
claude
```

A subagent, the helper agent Devon is waiting on, then moves to the background once it has run for approximately two minutes. There is one exception. If Claude queued a tool call behind the subagent, such as a file edit, the subagent finishes in the foreground before that call starts.

On Claude Code v2.1.212 or later, the variable has a second effect: it enables automatic backgrounding of long MCP (Model Context Protocol) tool calls in non-interactive mode, the mode started with `-p`.